**A note to a new teammate: where to begin with Managed Agents security**

Welcome aboard. You will be looking after our agents on Claude Managed Agents, a beta feature, and I want to give you the order in which to think about their security.

Every setting serves one of two purposes. It either narrows what an agent can reach and do, or it protects our Claude API credentials. Anthropic ranks the settings by importance, and I suggest learning them in that order: where the agent runs, then network limits, then credentials in vaults. Restrictions on the web tools, approval of risky actions and the smallest tool set follow.

The first decision is the sandbox, the place where the agent's tools run. Pick a cloud sandbox by default. Self-hosting is for tools that have to run on infrastructure we control, and it makes isolation and hardening our job.

The second is the network. A cloud environment should have `networking.type` set to `limited`, with only the hosts the agent needs in `allowed_hosts`. Set `networking` in every create request, because a request that omits it might get `unrestricted`.

You don't have to find the gaps by eye. Update Claude Code, set up the `ant` CLI for the agent's workspace, and then run this command from the Claude API skill that comes with Claude Code:

```text
/claude-api managed-agents-secure
```

It compares an agent, its environments and its vaults with Anthropic's recommendations. Running it modifies nothing. You get a report of the settings to change, each with its recommended value, plus the questions that only you can answer. Making the changes is still your work.